# Troubleshooting: Claude Code startup and requests in a managed organization

These entries are for administrators whose Claude Code users run version 2.1.359 (January 5, 2027), which changed each behavior below.

**The first request pauses.** Server-managed settings are settings that sessions receive from a server. With this release, the first request began waiting as long as 30 seconds for server-managed settings that set `ANTHROPIC_BASE_URL`, `ANTHROPIC_API_KEY`, `ANTHROPIC_AUTH_TOKEN` or a cloud provider.

**The session stops with an error.** When server-managed settings set `ANTHROPIC_BASE_URL`, a cloud provider or an API key, sessions began stopping with an error until those settings load. Check whether the settings are reaching the session.

**Cloud sessions, voice mode or claude.ai connectors are missing.** Under an Enterprise Admin Console sign-in, 2.1.359 turned all three off, even for a user who sets `ANTHROPIC_BASE_URL` personally. Setting that variable does not bring them back.

**The gateway refuses requests.** Sessions at an Enterprise admin console gateway started sending tool search requests. Look at the error that the gateway returns. If it refuses these requests with an error other than 400 or 422, turn off "Enable tool search" in the console.

**Hooks on Amazon Bedrock use only certain regions.** Prompt hooks and agent hooks on Bedrock were changed to stay in the regions of a managed `availableModels` list. The condition is that `availableModelsMatch` is `"exact"`.

To confirm which version a machine has installed, run:

```bash
claude --version
```